**Two upgrade plans depending on the release installed**

GKE never moves a cluster back to an earlier minor version, so anyone installing release 0.16.0 of self-hosted Claude Managed Agents keeps the cluster on 1.35 with automatic upgrades held. Someone newly installing the latest release on a version older than 1.36.3-gke.1767000 holds upgrades too, then migrates the sandboxes while the hold still lasts. The risk on those older versions is that an automatic upgrade breaks sandboxes, which there use the Agent Sandbox add-on's `v1alpha1` API.